Claude Design can start from a real codebase when the task is a feature for an existing app or website. The user either connects GitHub or works from a local codebase in Claude Code, Anthropic's coding tool. Claude then fetches the components and existing screens and uses them as a starting point. Anthropic product designer Nate Parrott wrote on July 24, 2026 that with a few tries it can recreate existing designs "with pretty high fidelity."